With the `--web` flag, `ant beta:sessions connect` swaps its terminal view for a browser one. Anthropic's `ant` CLI starts a server on `127.0.0.1` and serves the Console's session viewer from it for the chosen Claude Managed Agents session. The page sends its requests to the `ant` process alone, and that process calls the Claude API, so credentials remain in the CLI. In a multiagent session, this viewer tracks every thread.

```sh
ant beta:sessions connect sesn_011CZkZAtmR3yMPDzynEDxu7 --web
```